`tool_choice` values `any` and `tool` share one token count per model for the tool use system prompt, which the Claude API adds when at least one tool is provided.

| Claude models | Tokens |
| --- | --- |
| Opus 4.1, Opus 4, Sonnet 4 | 315 |
| Opus 5, Haiku 5.5 | 406 |
| Opus 4.8 | 410 |
| Sonnet 5 | 474 |
| Opus 4.5, Sonnet 4.5, Haiku 4.5 | 588 |
| Opus 4.6, Sonnet 4.6 | 589 |
| Opus 4.7 | 804 |

Opus 5.6, Opus 5.5, Sonnet 5.6 and Sonnet 5.5 have no listed count for these values.